**Respond in all channels and Enterprise Grid shared channels**

**Respond in all channels** is a Claude Tag switch on the **Slack** page of admin settings. When it is off, a channel shared across workspaces in a Slack Enterprise Grid can show a notice that starts "Claude is off in channels shared across your Slack workspaces". To clear it, an Owner or a Claude Tag admin opens `claude.ai/admin-settings/claude-tag`, selects the **Slack** row on the **Channels** tab under **Claude's access**, and turns on **Respond in all channels**. Turning on the channel's own **Enable Claude Tag in this channel** switch leaves the notice in place.